**Q: What basic labels and timestamps come back from `anthropic_beta_deployment`? Any limit on the key-value tags?**

A: The `anthropic_beta_deployment` data source in the Anthropic Terraform provider returns six descriptive read-only attributes for a Claude Managed Agents deployment. `id` is its unique identifier, `name` is a human-readable name, and `description` says what the deployment does. `created_at` and `updated_at` give the times it was created and last updated. Those five are Strings. The key-value tags are in `metadata`, a Map of String holding arbitrary pairs, with a maximum of 16 pairs.

```hcl
data "anthropic_beta_deployment" "example" {
  deployment_id = var.deployment_id
}

output "deployment_metadata" {
  value = data.anthropic_beta_deployment.example.metadata
}
```